Automatic resumption by the SDK is one way to run Resumable Messages, the beta feature of the Claude API for continuing paused turns. In this mode, the spending control is the SDK's limit on resuming requests, and the developer should set it. The limit matters because the API bills each request of the turn that it serves, retries included.